The privilege-log-review skill in Anthropic's claude-for-legal repository (litigation-legal plugin) sets a condition on recommending production of documents. Claude is told to confirm the forum's waiver doctrine for each privilege claimed before it recommends producing anything. The skill also directs that `[UNCERTAIN]` flags, its marker for an unresolved point, stay on waiver calls until counsel confirms. The check is made privilege by privilege because the skill describes attorney-client waiver and work-product waiver as differing in breadth.